**Receiving images from MCP tools in C#**

A tool on an MCP (Model Context Protocol) server can return images in its result, a beta capability that Anthropic C# SDK 13.23.0 added on 2026-12-18. A loop over `mcp_tool_result` content can no longer treat everything as text, because the beta types changed those items to text or image blocks; the type of every item has to be inspected before it is read. Requests drop the earlier MCP beta headers and send one replacement, `mcp-client-2026-11-21`.